**Where a `request_uri` is obtained**

The browser does not carry an approval's details, such as the scope and the customer's user profile ID, to Claude's authorization server. Your back end delivers them directly and receives a `request_uri` in the response. The call is a POST to `https://auth.claude.com/v1/oauth/par`, known as a pushed authorization request, and each Linked billing approval (Claude Platform OAuth, beta) begins with one.